A physics tutor wants his student to review an idea from the last lesson before they meet again. Static notes have not worked well, and he would like something with moving visuals and equations that he can send as a single web address.

The Explain by Scrimba plugin in the Claude marketplace fits this goal. It lets a user ask their agent to explain a topic as an instant narrated slideshow. According to Scrimba's listing, the slideshows are built live with animations, diagrams, maths and code, and each one is delivered at a shareable scrimba.com link.

For the tutor, the animations and maths cover the visual and symbolic sides of the idea. He asks his agent to explain the concept with the plugin, and he passes the scrimba.com link on to the student.